Picking a thinking depth for a first Claude Fable 5.2 evaluation takes no configuration. The effort parameter, which governs that depth, offers the full range of five values on this model: `low`, `medium`, `high`, `xhigh` and `max`. A request that sets none of them runs at the level where most of the capability gain has already arrived. That level, the API default and the place to begin, is `high`.